**Q: I dropped my React file into `agent/custom_scripts/components/` in the email agent demo, since that looked like the obvious place. Wrong folder?**

Yes. In the email agent demo (anthropics/claude-agent-sdk-demos), that folder is for component metadata, not React code. React components belong in `client/components/custom/`, next to `ComponentRegistry.ts`, the file where components are registered.

The rest of `agent/custom_scripts/` is laid out like this:

- `ui-states/` holds UI state templates, such as `task-board.ts`.
- `actions/` holds actions that update UI state.
- `listeners/` holds listeners that update UI state, such as `task-extractor-listener.ts`.
- `.logs/ui-states/` holds state update logs.

The backend managers live in `ccsdk/`: `ui-state-manager.ts` handles state management and `component-manager.ts` handles component management.